Tool calls, code execution and network egress each widen what an AI agent is able to do, and an agent with read/write access raises a different concern from one limited to reading. Whatever the agent does is also carried out under someone's or something's identity, which a reviewer has to establish. Anthropic gathers these points under the actions question of its four-question agent risk framework, described by Deputy CISO Jason Clinton in his CISO guide to agentic AI.